**I assumed `--strict-mcp-config` would be fine under our company's MCP policy, at least in cloud sessions. Is it?**

No, it fails in both places. The `--strict-mcp-config` flag is a request to replace the managed set of MCP servers, meaning the set an administrator fixed by deploying `managed-mcp.json`. When that file is deployed and Claude Code can read and parse it, passing the flag makes Claude Code exit at startup, whether you are on a workstation or in a cloud session.

You may be thinking of `--mcp-config`, whose behavior does depend on location: a workstation exits, while a cloud session skips the host-delivered servers apart from a few exceptions. `--strict-mcp-config` has no such split.